A junior designer at a language-learning startup fills in the section on how the team will know a new lesson screen worked. She writes "improve user experience" and moves on. That exact phrase is the example of vagueness in the write-spec skill of Anthropic's product-management plugin, which says a spec's success metrics should be specific and measurable. Its guidance on targets contrasts "50% adoption within 30 days" with "high adoption", and asks for a measurement method (what tool, what query, what time window) and an evaluation point such as 1 week, 1 month or 1 quarter post-launch. It also distinguishes leading indicators, which change within days to weeks, like task completion rate, from lagging ones, like retention impact, which take weeks to months. She would choose such a metric for the lesson screen and attach a numeric target and date.